`claude-opus-4-6`, `claude-opus-4-7` and `claude-opus-4-8` are Active (fully supported and recommended) on Anthropic-operated platforms, with tentative retirement not sooner than February 5, April 16 and May 28, 2027 respectively. The earlier `claude-opus-4-5-20251101` was deprecated on November 23, 2026, so it functions but is no longer recommended, and its listed retirement date is January 22, 2027. On Microsoft Foundry, Azure subscriptions that sent it requests before January 22, 2027 have until February 22, 2027. Partner-operated platforms such as Amazon Bedrock set their own dates.